**I was reading the listing for the Delegating to Agents plugin, and I assume it bundles a separate skill for each agent it supports, one for Codex, one for Cursor and so on. Have I got that right?**

No, the plugin includes a single skill, named `delegating-to-agents`. That one skill covers handing bounded work to another AI agent's command-line or text-based interface, whether the agent is Codex, Cursor, Pi, Claude Code or Hermes. According to the plugin's listing in the Claude marketplace, a handoff comes with four things: a complete brief, an isolated workspace, progress updates that you can watch, and results that are reported back up the chain.